**Back-to-back same-role messages shift the reported position**

Two messages of one role in a row count as a single message when the Claude API reports where a thinking block failed the prefix check, and a `role: "system"` message is likewise folded into its predecessor. The number in the "bound to a different conversation" error may then fall below your array index. For a manual fix on a model with preserved thinking, such as `claude-fable-5-1`, take out all `thinking` and `redacted_thinking` blocks from such a history. A location that counts each message individually is the `path` of an `input_transformations` entry.